A customer emails a support engineer: the agent keeps clicking just beside the button it should press. He wants to reproduce the miss on its own, away from the full workflow.

The localization playground in Anthropic's computer use reference implementation suits this case. It starts with:

```
uvicorn localize.server:app --reload --port 8001
```

He can upload any image, ask the model to point at a target, and see the predicted coordinates rendered back on the image at both display and native resolution. In its May 13, 2026 guide to computer and browser use with Claude, Anthropic calls this the fastest way to diagnose whether a click miss is a resize bug, a coordinate-scaling bug, or a genuine model error. The guide finds it especially useful for reproducing a customer's report of bad clicks in isolation.